`aws_region` and `api_key` pass the region and API key directly when you create a Claude Platform on AWS SDK client, as an alternative to environment variables. In Python, with the key held in `token`:

```python
from anthropic import AnthropicAWS

client = AnthropicAWS(api_key=token, aws_region="us-west-2")
```

TypeScript and PHP spell them `awsRegion` and `apiKey`. Go has `AWSRegion` and `APIKey`, Java has `.region()` and `.apiKey()`, C# has `AwsClientOptions.AwsRegion` and `AwsClientOptions.ApiKey`, and Rust has `.region()` and `Auth::ApiKey`.